A customer using a Claude model that has not been designated for additional safeguards sees no change in terms: the existing agreement and the configured retention settings continue to apply. The separate rules on data handling, privacy, and access take hold only for models on Anthropic's list of designated models, which includes Claude Fable 5.2 and Claude Mythos 5.1. Those rules are the Covered Model policies, and the listed models are the Covered Models.